**Troubleshooting: the first hybrid query in the MongoDB Atlas example for Claude Managed Agents**

This entry covers the Python fraud-review notebook in the Claude Cookbook (published June 22, 2026), which gives a Claude Managed Agent its data from MongoDB Atlas through `pymongo`. `coll` is the collection of seeded transactions.

*Search indexes lag behind newly seeded documents.* Atlas Search is eventually consistent, so an index can exist before it reflects the latest writes. The notebook's `ensure_indexes` helper creates the vector and Atlas Search indexes if they are absent, then blocks until both are queryable and show the seeded data. A preflight check follows:

```python
ensure_indexes(coll, dim=EMBED_DIM)
check = preflight(coll)
for issue in check["issues"]:
    print("PREFLIGHT:", issue)
assert check["ok"], "Fix the preflight issues above before continuing."
```

*The version assertion fails.* Hybrid search relies on MongoDB's native `$rankFusion` stage, which needs MongoDB 8.0 or later.

```python
version = server_version(coll)
assert supports_rank_fusion(version)
```

As of June 22, 2026, every current Atlas cluster ran 8.0+, the free M0 tier included, so a failure means `MONGO_URI` points at an older self-hosted server. Move to an Atlas cluster of any tier or to self-hosted MongoDB 8.0+.

*No embedding provider key is available.* None is needed for this test. The seed fixture ships precomputed embeddings, and a stored one can serve as the query vector:

```python
query_doc = coll.find_one({"transaction_id": "txn-review-struct"})
qvec, query = query_doc["embedding"], "structuring: cash deposit just under the threshold"
hits = list(coll.aggregate(build_rank_fusion_pipeline(qvec, query, k=3)))
```

*Client code tries to merge two result lists.* Remove that step. `$rankFusion` executes the vector pipeline and the full-text pipeline on the server and combines them by reciprocal rank, returning one result set without a second round-trip.